**Design note: calling Voyage AI without a client library**

*Context.* Our Claude application needs text embeddings, meaning vectors that let us compare texts by semantic similarity. Anthropic does not provide an embedding model, and we have chosen Voyage AI's `voyage-4`.

*Options.* Voyage AI embeddings are available through three interfaces: the official `voyageai` package for Python, an official TypeScript client, and plain HTTP requests to the Atlas Embedding and Reranking API. The models are also on AWS Marketplace via MongoDB's seller profile, for teams that want to deploy them that way.

*Decision.* The indexing service is written in neither Python nor TypeScript, so it will send HTTP requests, authenticated with a model API key from MongoDB Atlas.

*Request.* The URL is `https://ai.mongodb.com/v1/embeddings`, and each call sets two headers:

```text
Content-Type: application/json
Authorization: Bearer $VOYAGE_API_KEY
```

The JSON body has this form:

```json
{"input": ["Sample text 1", "Sample text 2"], "model": "voyage-4", "input_type": "document"}
```

Indexing uses `"document"` because the texts are the corpus to be searched. Search queries get `"query"` as their input type.

*Response handling.* The parser expects a JSON object whose `object` field is `"list"`. It loops over `data`, where each item has `"object": "embedding"`, and stores the item's float array from `embedding` along with its `index`. It also logs the `model` name and the token count found at `usage.total_tokens`.

*Scoring.* Because Voyage AI vectors are normalized to length 1, the service scores matches with a dot product, which gives the same value as cosine similarity.